For work on assets, software and devices in a Resolve environment, Claude can be given a group of named tools. Two begin with "get": `get_asset` and `get_device`. Two begin with "delete": `delete_asset` and `delete_software`. The rest begin with "create": `create_asset`, `create_asset_common_model`, `create_asset_label`, `create_asset_location`, `create_asset_location_details`, `create_asset_manufacturer` and `create_software`. These are among the tools of the LogMeIn Resolve connector in the Claude marketplace.